# Questions and answers: Create Workspace Member (Claude API, beta)

Create Workspace Member adds a user to a Workspace through `POST /v1/organizations/workspaces/{workspace_id}/members`. These are questions that come up while writing a client for it.

**Must the request include `anthropic-version`?**
No. For this endpoint the header is an optional string. A request that does send it can look like `anthropic-version: 2026-10-21`.

**Which error codes are specific to this endpoint?**
There are two. `workspace_member_limit_exceeded` arrives with HTTP status 400, and `sandbox_egress_restricted` arrives with HTTP status 403.

**Where does a client find those codes?**
Each one is the value of `error.details.error_code` in the response body. A handler reaches it by going from `error` to `details` to `error_code`.

**Is handling those two codes enough?**
It is not, because every method of the Claude API can also return the general HTTP errors. A client needs a path for those as well.

**Why does `workspace_billing` appear among the response roles when a request cannot use it?**
The request and the response use different role types. The returned `BetaWorkspaceMember` object types its `workspace_role` field as `BetaWorkspaceRole`, which covers `"workspace_admin"`, `"workspace_billing"`, `"workspace_developer"`, `"workspace_restricted_developer"` and `"workspace_user"`. The request body uses a type without the billing role, so Create Workspace Member cannot assign `workspace_billing` to a new member even though the response type lists it.